**What must be ready before the first sign-in**

Cost attribution should be switched on before anyone signs in, alongside budget alerts at the cloud provider. Models must be enabled or deployed there, with the inference role granted and sufficient quota requested. The IdP is linked to the provider and tested with a small group, the needed network hosts are opened, and endpoint security tools are told to allow the app based on its signing identity. Admins create the configuration either in the app, exporting it for MDM, or in the Enterprise Admin Console. These tasks make up Phase 2 of moving from Claude Enterprise to Claude Desktop on 3P (third-party provider).